**`tests/test_example_postgres_session_store.py` cleans up after itself**

`tests/test_example_postgres_session_store.py` is the live test module for `PostgresSessionStore`, the Postgres reference session store adapter in the Claude Agent SDK for Python. It connects to a real server and runs only when `SESSION_STORE_POSTGRES_URL` is set. Each run creates a table with a random suffix in its name and issues a `DROP` on that table at teardown, so the target database is left clean.